# Code review: runner image for a Claude Code self-hosted environment

**Pull request:** Dockerfile for runners, the processes that execute Claude Code cloud sessions in our self-hosted environment (public beta, Team and Enterprise plans). The runners use ARM nodes, serve Claude Tag channel sessions and start with `--capacity 4`.

```dockerfile
FROM debian:bookworm-slim
ARG CLAUDE_CODE_VERSION
RUN apt-get update && apt-get install -y --no-install-recommends git curl ca-certificates openssh-client jq
RUN curl -fsSL "https://downloads.claude.ai/claude-code-releases/${CLAUDE_CODE_VERSION}/linux-x64/claude" \
      -o /usr/local/bin/claude && chmod +x /usr/local/bin/claude
ENTRYPOINT ["claude"]
```

**Add `python3` to the package list.** The hooks that Anthropic's control plane gives Claude Tag sessions run `python3`, including the one that has Claude post its Slack reply, so it must be on `PATH`.

**Fix the platform in the URL.** ARM nodes need `linux-arm64` in place of `linux-x64`. A later move to Alpine or another musl-based image would mean `linux-arm64-musl` (or `linux-x64-musl` on x64) plus extra packages. Because this is the standard Claude Code release location, we can verify the binary against the release's signed manifest.

**Restore the git settings** from Anthropic's minimal Dockerfile:

```dockerfile
RUN git config --system user.name "Claude" \
 && git config --system user.email "noreply@anthropic.com" \
 && git config --system --add safe.directory '*'
```

**Confirm the version.** A runner needs Claude Code v2.1.224 or later, and serving Claude Tag raises that to v2.1.229. A self-hosted Agent Proxy would call for v2.1.352 or later, with `iputils-ping` added for the egress check script.

**Blocking: capacity.** The `--capacity 4` value matches Anthropic's deployment recipes and lets one container run up to four concurrent sessions from the same locked owner, so sessions lack per-session container isolation. Before this environment touches production systems, run `--capacity 1` with one container per session, or switch to on-demand runners, which also keep the environment secret off session-running hosts. Adding the Anthropic git proxy requires `--capacity 1` as well.